A data team complains that each new Claude Code cloud session waits for a machine to boot. Their operator, Sofia, has a cron job that launches spare runners every morning and another that removes them at night.

The Claude Code self-hosted orchestrator, part of self-hosted environments in public beta on Team and Enterprise plans, can replace both jobs. `--min-idle <n>` keeps at least N idle session slots free by spawning standby runners proactively. Its default is `0`, which turns pre-warming off.

```
claude self-hosted-runner orchestrator --hooks-dir /etc/claude/hooks --min-idle 2
```

Sofia pairs this with the runner's `--exit-if-unused-min` flag, for example `--exit-if-unused-min 10`, so surplus standby runners reclaim themselves. If she also wanted `--hook-label`, which passes session labels to the `spawn-runner` hook, she couldn't pre-warm, because that flag requires `--min-idle 0`.